Get Compliance Role, the Claude API endpoint that returns one role of an organization, can be called from a shell with curl:

```bash
curl https://api.anthropic.com/v1/compliance/organizations/$ORG_UUID/roles/$ROLE_ID \
    -H 'anthropic-version: 2026-10-21' \
    -H "Authorization: Bearer $ANTHROPIC_COMPLIANCE_API_KEY"
```

`$ORG_UUID` stands for the organization UUID, `$ROLE_ID` for the role's tagged ID, and `$ANTHROPIC_COMPLIANCE_API_KEY` for the compliance API key. The command sends a GET request with two headers, and a 200 response contains the role as JSON.